**`ref` in a design system marketplace entry**

`ref` pins the Git marketplace from which Claude Desktop on third-party (3P) gets an organization's design system plugins. Its value must be a full 40-character commit, and a branch or tag isn't valid. In the Enterprise Admin Console the commit goes in the **Ref** field, while MDM and bootstrap configurations set it in the entry under `allowedPluginMarketplaces`:

```json
{
  "source": "github",
  "repo": "acme/brands",
  "ref": "3f9c1a7be04d52816f0c9d3e8a7b64125de0f983",
  "credentialKind": "userGit"
}
```